**Oops, wrong screenshot sent. Is there an undo?**

*I put the wrong picture into a Claude API request as base64. Can I delete it, and will it end up in training data?*

You can't delete an image once it has been sent to Claude that way. The exception is the Files API, which lets you upload an image once and reference it by `file_id`: images uploaded there can be deleted there. If removing files later is useful to you, choose that route next time.

As for training, Anthropic doesn't use uploaded images to train models. Its privacy policy page explains how uploaded images and other data are handled, and its API and data retention documentation covers how long images are kept.